# Decision guide: Claude Code CLI or the Code tab in Claude for Government

Claude for Government users can meet Claude Code in two places: the command-line tool and the **Code** tab in Claude Desktop. Claude Code is in early access in Claude for Government. What an administrator configures depends on which of the two a device runs.

**Users work in a terminal.** Put managed settings on each macOS, Windows, or Linux device so that Claude Code sends people to the agency's Claude for Government sign-in. Organization-wide Claude Code settings are handled separately, on the **Config** page, which also holds the **Claude Code** switch that enables the tool.

**Users work in the Code tab.** Enable the **Code in Claude Desktop** switch. The **Claude Code** switch is not the one that turns the tab on, and sign-in for the tab happens through Claude Desktop.

**A device runs both.** Turn on each switch, and account for two interactions between the products:

- The `env` block of the Claude Code managed settings, which holds environment variables, also applies to Code tab sessions.
- Claude Desktop supplies a policy of its own, and that policy includes Code's sandbox. Claude Code can ignore it unless the managed settings contain this top-level key:

```json
"parentSettingsBehavior": "merge"
```

With `"merge"`, wherever the managed settings govern Claude Desktop's sessions, the Claude Desktop policy is layered underneath them. The key is meant for devices that also run Claude Desktop, whereas `forceLoginMethod`, `forceLoginGatewayUrl`, and `env` are required on every device connecting the command-line tool.